**`disable-model-invocation` in Claude Code slash commands**

`disable-model-invocation` is a field in the YAML frontmatter of a Claude Code slash command, the optional metadata block at the top of the command's Markdown file. It takes a Boolean value, it is not required, and it defaults to false. According to the frontmatter reference in the plugin-dev plugin's command-development skill, its purpose is to prevent the SlashCommand tool from programmatically invoking the command. An author turns it on with one line:

```yaml
disable-model-invocation: true
```